**Engineer's log: first week piloting Claude on support tickets (illustrative)**

**Monday.** I authenticated to the Claude API with CLI sign-in, since the pilot runs on my own machine. If we deploy the router as a service, Workload Identity Federation is the option I noted for that setting.

**Tuesday.** I adopted Anthropic's example user intent categories, which label what a customer wants, as a draft. I also asked Claude for a short explanation alongside each classification. Our previous ML model, like many traditional ones, gave little insight into its decisions.

**Wednesday.** Reading the explanations with the support lead showed us where our definitions were thin. We had been using "bug" loosely. The example taxonomy lists software bug under technical issue and bug reports under feedback, so we need to state which tickets belong where. Security has a similar split: urgent security issues fall under emergency support, and suspicious activity reports fall under security concerns.

**Thursday.** Three test tickets mentioned compatibility, and we agreed that they belong in three places:

- "The update stopped working with my printer" is a compatibility issue, under technical issue.
- "Will this model work with my laptop if I buy it?" is a product compatibility question, under product information.
- "Does your API work with our CRM vendor's connector?" is a third-party compatibility inquiry, under integration and API.

**Friday.** The support lead asked to keep the explanations after the pilot. They help her team trust the automated routing, and they show what to adjust when a ticket lands in the wrong queue.